At a small font foundry, a developer pulled a community base image, added glyph-checking tools, and started letting an agent work in it on the foundry's server. He keeps expecting a scan report or approval notice for the container, and takes the silence as a pass.

No such check exists. For self-hosted sandboxes in Claude Managed Agents (beta), Anthropic does not inspect or verify the sandbox image or runtime, and a supply-chain compromise in the image is not detectable from Anthropic's side. Image quality and runtime hardening rest with the developer.

Three recommended practices give him a starting point:

- Run as a non-root user.
- Use a read-only root filesystem.
- Drop the Linux capabilities that the sandbox does not need.